**Six operations, four paths, one tag**

Six endpoint operations, four path templates and a single tag make up the inventory for one Zoom product area. These are the four path templates:

```
/aiservices/scribe/jobs
/aiservices/scribe/jobs/{jobId}
/aiservices/scribe/jobs/{jobId}/files
/aiservices/scribe/transcribe
```

Every operation falls under the tag named Scribe. The numbers come from the "Zoom AI Services API" reference in the partner-built Zoom plugin for Claude (in Anthropic's knowledge-work-plugins repository), which notes that the "current OpenAPI surface is Scribe-focused."